**Q: When Claude is connected to lots of sources through MCP, how would a skill tell it where to look first? A concrete example would help.**

A skill can spell out the order of sources. Anthropic calls this "clear discovery" in its article "Extending Claude's capabilities with skills and MCP servers," and it gives two illustrations. A meeting prep skill might specify checking the project page first, then previous meeting notes, then stakeholder profiles. A research skill might say to start with the shared drive, cross-reference against the CRM, then fill gaps with web search. Model Context Protocol (MCP) servers give Claude access to external systems, and the skill carries the institutional knowledge about which sources matter for which tasks.